**Handling `user_profile_billing_not_authorized` in a Linked billing app**

`user_profile_billing_not_authorized` means that the customer being billed no longer has a Linked billing connection (Claude Platform, beta). It typically begins within about 10 seconds of the connection ending, under two conditions: the app still exists, and no new connection has taken the ended one's place. Error handling should also allow for `401 authentication_error`, which a request can get instead when it uses the access token of the ended connection.